**Can a session override get around a retired model?**

*My Claude Managed Agents agent is still on a model that's now retired. Could I override the model at session creation? And could I use an override to keep running the retired one?*

Yes to the first, no to the second. A session override is a model your code sets when it creates a session. In Claude Managed Agents (beta), an override that names a supported model takes the place of the agent's retired model for that session.

The retired model itself can't be selected: a request that sets it, whether on an agent or in a session override, returns a 400 error. The override also covers only that one session. Update the agent so that sessions created without an override work too.